**Q: The activation flow for Claude Models on Google Cloud (Anthropic managed) asks for a contact email. Is it a throwaway field used only for the setup link?**

It has uses beyond that link. Anthropic sends setup notices and service notices to the contact address, so it stays relevant after activation.

One more use is conditional. If you enable HIPAA readiness, Anthropic records the contact address together with your acceptance of the Business Associate Agreement (BAA).

The address is not how people get into the Claude Console later. With Claude Models on Google Cloud (Anthropic managed), you can't sign in to the Anthropic organization by email. You click **Open Claude Console** on the Claude page in the Google Cloud console instead.